Rerunning a half-finished setup, the developer of a trivia-night question writer built on Claude gets an error saying Anthropic's application already exists in the tenant. He considers deleting the entry and starting over, because he needs its ID for a later command.

No deletion is called for. When setting up customer-managed encryption keys (CMEK) for Claude with Azure Key Vault, an "already exists" error from `az ad sp create` has a simple way forward. Azure CLI users read the service principal's `id` directly:

```bash
az ad sp show --id 8635ae1a-3e5d-44e8-a4ed-e0f614466f87 --query id -o tsv
```

People following the Azure portal steps just continue. To see the principal there, go to **Microsoft Entra ID > Enterprise applications**, clear the default application-type filter, and search for `anthropic-cmek-client-us`.